**Security and Identity: backend handling (Zoom plugin, Contact Center)**

The Zoom plugin's Contact Center security guidance, part of the partner-built Zoom plugin in Anthropic's knowledge-work-plugins GitHub repository, recommends where two operations should run. Its wording is: "Keep OAuth and app context decryption on backend where possible." The qualifier "where possible" makes this a preferred placement for Zoom Contact Center integrations and not an unconditional rule.